Keeping an eye on the backups of a ClickHouse Cloud service is something a user can do by talking with Claude. Three tools are named for that job: `list_service_backups` for the list of backups, `get_service_backup_details` for backup details and `get_service_backup_configuration` for the backup configuration. They are the backup tools of the ClickHouse connector, which is offered in the Claude marketplace for connecting Claude to ClickHouse Cloud.